Managing the lifecycle of a service in the Zoom Contact Center Android SDK involves four methods, according to the Android Reference Map in the contact-center skill of the partner-built Zoom plugin for Claude (anthropics/knowledge-work-plugins). One is shown taking an `item` argument, and the other three are shown with empty parentheses. Under the label "service lifecycle", the map names them in this order:

```
init(item)
login()
logoff()
fetchUI()
```